# Where a Linked billing request runs, and whose settings govern it

Linked billing, a beta feature of Claude Platform OAuth, separates the organization that runs a Claude API request from the organization that pays for it. The *app owner* registers an OAuth app and sends the requests. The *customer* links their own Claude organization to that app and is charged for requests whose `billing_policy` sets `bill_to` to `user_profile` (sent with the `user-profiles-billing-2026-10-01` beta header).

Execution stays with the app owner. A request billed to a customer is subject to the owner's rate limits, usage tier, model access, and service tier, and it is handled under the owner's data retention and encryption keys.

The customer's own data and network arrangements do not follow the bill. Their zero data retention (ZDR), business associate agreement (BAA), customer-managed encryption keys (CMEK), and IP allowlist have no effect on these requests.

Spending controls divide differently. Two customer-side controls apply: the monthly spend cap that the customer set for the app, and the monthly spend limit of the customer's organization. The spend limits that the owner configured for its own organization and workspaces do not apply.

The monthly spend cap of the owner's usage tier is a separate control from those self-set limits, and it does apply. Usage billed to customers adds nothing toward this cap. When the owner's organization reaches it, however, the Claude API refuses every request from that organization with `enforced_spend_limit_reached`, and customer-billed requests are among those refused.